**Designing a service with several endpoints on the Claude API. At what level should I configure thinking and effort if I rely on prompt caching?**

Pin them per route, and don't vary them per request. Any change to `thinking` or to top-level `effort` invalidates the messages cache, whichever model you use. The further damage is model-specific: on models that render the thinking configuration ahead of tools and system, the change invalidates the tools and system caches too, so nothing cached survives. As an example, give a summarization endpoint one fixed setting and a code-review endpoint another. If effort must change mid-conversation, some models accept it in a system message inside `messages[]`, behind the `mid-conversation-output-config-2026-07-01` beta, which preserves the cache.